A request that pairs a photo of a chart with a written question, and expects a written answer, fits a model whose input is text and images and whose output is text. If that model also has room for 1M tokens of context and can write up to 128K tokens in a synchronous Messages API call, the profile matches Claude Sonnet 4.6, the legacy Sonnet model with the ID `claude-sonnet-4-6`.